Credentials that a self-hosted Claude Managed Agents server stores in PostgreSQL are encrypted with a key made of 32 random bytes, encoded in base64. On the `postgres` backend, a missing key stops startup, except when `store.allow_unencrypted_credentials` is set to `true`. Both the Docker Compose install and the Kubernetes install supply the key. It can come only from the environment, never the YAML settings file, through `CMA_STORE__CREDENTIALS_ENCRYPTION_KEY`, the variable for `store.credentials_encryption_key`.